Two freelance translators in different countries compare what they pay for Claude Pro. The numbers don't match, and one of them was surprised that her checkout total was higher than the price she had first seen.

Neither is necessarily being overcharged. The Claude Pro plan costs $20 per month in the US, and pricing appears in local currency where that is supported. Monthly pricing varies by region. Tax handling also differs: some regions include applicable taxes in the displayed price, while others add tax at checkout, which would explain a total that rises at the last step. Each translator can see the current figure for her own region at claude.ai/upgrade or in her mobile app store. Anthropic can change price and plans at its discretion.